An infrastructure engineer does most of his coding with Claude on a remote build server, and some inside the Linux environment on his Windows PC. After loading a zip file onto his new PC, he sees one of those conversations and assumes it still works against the server.

It doesn't. An export from Claude Desktop on third-party (3P) doesn't move Code sessions on an SSH host or in Windows Subsystem for Linux (WSL). The zip file can hold copies of their conversations. If the import brings such a copy, that copy is a session on the new device and isn't connected to the host or to WSL.

If his organization uses Amazon Bedrock, he can continue an SSH session on the new device by resuming a session that is saved on the host.